An estate agent connected Zoom to her viewing-booking app in the morning, and by lunchtime the access token had run out. Dmitri, the contractor who built the app, does not want to ask her to click through the consent screen every hour.

Zoom User OAuth access tokens last 1 hour, and the flow provides a refresh token, listed with a 15-year lifetime, for renewing access. The Zoom plugin's authentication-flows guide in Anthropic's knowledge-work-plugins repository gives the request:

```bash
curl -X POST "https://zoom.us/oauth/token" \
  -H "Authorization: Basic $(echo -n 'CLIENT_ID:CLIENT_SECRET' | base64)" \
  -H "Content-Type: application/x-www-form-urlencoded" \
  -d "grant_type=refresh_token&refresh_token=REFRESH_TOKEN"
```

It goes to the same `https://zoom.us/oauth/token` endpoint used for the original code exchange, with the same base64 `CLIENT_ID:CLIENT_SECRET` Basic header and the same content type. Only the body differs: `grant_type=refresh_token` plus the stored refresh token.